`createSectionHeader(text)` is the function in the S&P Global tear-sheet skill that makes headings in a generated Word tear sheet. It returns a single paragraph of bold, size 22 (11pt) text in the PRIMARY color 1F3864, spaced 240 (12pt) before and 0 after. The thin rule beneath the heading is a bottom border on that same paragraph: `BorderStyle.SINGLE`, size 1, color CCCCCC.

```javascript
spacing: { before: 240, after: 0 }, // 12pt before, 0pt after
border: {
  bottom: { style: BorderStyle.SINGLE, size: 1, color: COLORS.TABLE_BORDER },
},
```